**Input validation in Claude Code command hooks**

Input validation is a security best practice in Anthropic's hook-development skill, which says command hooks (hooks that execute bash) should always validate their inputs. Its example script sets `set -euo pipefail`, reads stdin, extracts `.tool_name` with `jq -r`, and checks the name against a regex. On failure it writes a deny decision to stderr and exits with code 2.

```bash
#!/bin/bash
set -euo pipefail

input=$(cat)
tool_name=$(echo "$input" | jq -r '.tool_name')

# Validate tool name format
if [[ ! "$tool_name" =~ ^[a-zA-Z0-9_]+$ ]]; then
  echo '{"decision": "deny", "reason": "Invalid tool name"}' >&2
  exit 2
fi
```